When `view` targets a file, the Claude API memory tool (Claude 4 and later models) relies on the application to return the file's text in a `tool_result` block. In Anthropic's example, `content` starts with a sentence naming the path, and every following line of the file is preceded by its line number and a tab:

```json
{
  "type": "tool_result",
  "tool_use_id": "toolu_01D5E6F7G8H9I0J1K2L3M4N5",
  "content": "Here's the content of /memories/customer_service_guidelines.xml with line numbers:\n     1\t<guidelines>\n     2\t<addressing_customers>\n     3\t- Always address customers by their first name\n     4\t- Use empathetic language\n..."
}
```